**Claude Fable 5.2, Mythos 5.2, Mythos 5.1, Opus 5.6, Sonnet 5.6: failed prefix check**

These five models have preserved thinking, so requests that resend thinking blocks to them get a prefix check: a test that `system`, `tools`, and earlier messages haven't changed since each block was produced. If the check fails and the beta setting `prefix_mismatch_behavior` is unset, the result is a 400 error. One exception applies. Items in the Message Batches API that leave the setting unset receive no error, and the API can drop the failing blocks.